A link in a forum thread promises hosted tools that would let a language-tutoring app do much more. Yuki, who builds the app on the Claude API, has never heard of the company behind the link and is tempted to try it that evening.

The link points to a remote MCP server, a server that gives remote access to services and tools through the MCP protocol. Yuki could reach it with the Anthropic MCP connector API, but a review comes first. Users should connect Claude only to remote MCP servers they trust, and they should review each server's security practices and terms before connecting.

The same care applies to the example servers in the Claude Platform documentation, because those are third-party services that Anthropic does not own, operate, or endorse. Yuki reads the company's terms and security practices, and she leaves the server unconnected unless they earn her trust.